**Design note: surviving a KMS outage on Claude with CMEK**

This note covers a service that calls both the Claude Messages API and the Message Batches API from a workspace using customer-managed encryption keys (CMEK). Under CMEK the key is kept in our key management service (KMS), so Anthropic has to be able to reach it.

**Timeline of an outage.** If Anthropic can't reach the key, with a KMS outage being one possible cause, requests that store data under the key might keep succeeding for up to 1 hour. Past that point they fail, and they go on failing until Anthropic can reach the key again. Early successes therefore don't show that the outage is harmless.

**Messages API path.** These failures come back as a 503 error with the code `cmek_key_unreachable`. They can be retried, so our client should queue such requests and send them again.

**Batch path.** The Message Batches API handles the retries itself. It keeps trying until the key becomes available or the batch expires. We add no retry logic for this error while a batch is active, but we must plan for an outage that outlasts the batch.

**Telling an outage from a disabled key.** The error code separates the two cases on the Messages API:

| Status | Code | Meaning | Response |
| --- | --- | --- | --- |
| 503 | `cmek_key_unreachable` | Anthropic can't reach the key | Retry |
| 400 | `cmek_key_disabled` | The workspace's key is disabled | Re-enable the key, then resend |